**User-level instructions and their limits**

User-level instructions are requirements written into the user message itself, such as telling Claude in each conversation to "mention AWS services" and "don't mention competitors." For a chatbot built with Claude on Amazon Bedrock, this method is weaker than a system prompt, which gives Claude a role apart from the user's messages. It has four limitations:

- The developer has to anticipate every possible question and edge case.
- The instruction list grows unwieldy and repetitive.
- Users see all the internal instructions, which clutters the conversation.
- The requirements change with the specific question being asked.